`attested_by` identifies, by user ID, the person who made an attestation on a claude.ai Security posture control. The field belongs to the response of the Compliance API's Security posture results endpoint, which does not return it in every case. Two kinds of key can read it: one that holds both `read:compliance_org_data` and `read:compliance_user_data`, or one that holds `read:org_audit`. The field also covers attestations that were made before you had access.